The maintainers of a gardening-advice assistant on Claude Sonnet 5.5 have three bugs on their board. Each one alters messages already sent, and each makes the model lose its earlier reasoning. One engineer is free this week, and the team can't agree on which ticket comes first.

The losses come from preserved thinking on the Claude API: a `thinking` block's `signature` records the system prompt, tools and messages before it, so an edit to any of them invalidates later blocks. Causes are best fixed in order of turns of reasoning lost. The replay probe, which resends a slice of test conversations, gives a per-conversation summary containing both `distinct_dropped_blocks` and the pattern diagnosed at the first break. For each cause, add up `distinct_dropped_blocks` across the conversations whose first break carried that pattern. If re-rendered prompts total 410 and trimmed tool results total 55, the prompt goes first.